The `resources` array of an enclosing skill includes the files of any skills nested inside it, according to SEP-2640, the Final MCP Skills Extension proposal created 2026-04-23. From the enclosing skill's perspective those files are supporting files, and the array must list all of a skill's files. One file may therefore appear in both the enclosing skill's entry and the nested skill's entry. A change to the nested skill counts as a change to the enclosing skill's set.